**Side by side: shell and JavaScript steps for getting a GitHub OIDC token for Claude**

A GitHub Actions job that authenticates to the Claude API through Workload Identity Federation (WIF) first needs a signed JSON Web Token (JWT) from GitHub, saved to a file. There are two ways to write that step.

| | Shell step | JavaScript step |
|---|---|---|
| Mechanism | `curl` and `jq` | `actions/github-script@v8` |
| Request | URL in `ACTIONS_ID_TOKEN_REQUEST_URL`, bearer credential in `ACTIONS_ID_TOKEN_REQUEST_TOKEN` | `core.getIDToken(audience)` |
| Audience | Query parameter | Function argument |

The shell version relies on two environment variables that the runner exposes inside the job:

```yaml
- name: Fetch GitHub OIDC token
  run: |
    curl -sS -H "Authorization: Bearer $ACTIONS_ID_TOKEN_REQUEST_TOKEN" \
      "$ACTIONS_ID_TOKEN_REQUEST_URL&audience=https://api.anthropic.com" \
      | jq -r .value > /tmp/gha-jwt
```

The JavaScript version offers the same capability:

```yaml
- name: Fetch GitHub OIDC token
  uses: actions/github-script@v8
  with:
    script: |
      const fs = require('fs');
      const token = await core.getIDToken('https://api.anthropic.com');
      fs.writeFileSync('/tmp/gha-jwt', token);
```

Pick whichever language you prefer, since the result is a JWT in `/tmp/gha-jwt` either way. Both versions depend on the `id-token: write` permission at workflow or job level, because GitHub issues identity tokens only to jobs that explicitly request them.

Once decoded, the JWT describes the run. It holds `iss`, `sub` and `aud` (here `https://api.anthropic.com`), the repository claims `repository` and `repository_owner`, the `ref` and `sha`, and the `workflow`, `actor` and `event_name`. Your Anthropic federation rule, the resource that decides which runs can authenticate, matches against those claims.